A vendor sells a real-estate listing writer that each brokerage runs in its own cloud account. Before signing a brokerage that uses Microsoft Foundry, the lead developer asks whether declined requests will be reported there, or whether she needs a separate text-matching hack for that customer.

She doesn't. On Claude Platform, a request declined by a safety classifier returns a refusal response, which is an HTTP 200 with `stop_reason: "refusal"`. Refusal responses are stable on seven platforms:

- Claude API
- Claude Platform on AWS
- Amazon Bedrock
- Amazon Bedrock (bedrock-runtime)
- Claude Models on Google Cloud (Anthropic managed)
- Claude Models on Google Cloud (Google managed)
- Microsoft Foundry

Whichever of these a brokerage chooses, the listing writer should look at `stop_reason` to detect the decline, on a model that supports refusal responses, such as `claude-sonnet-5-6`.